# Listing the members of a Workspace in the Claude API

The Claude API has an endpoint named List Workspace Members, which answers the question of who belongs to a particular Workspace. It is called with the HTTP method GET at this path:

```
GET /v1/organizations/workspaces/{workspace_id}/members
```

The segment in braces is the endpoint's only path parameter. `workspace_id` is a string holding the ID of the Workspace, so each request concerns exactly one Workspace, the one named in the URL.

Results arrive in pages. The endpoint uses cursor pagination, in which the ID of an object marks a position in the list and the caller asks for the page on one side of that position. Three query parameters control this: `after_id`, `before_id` and `limit`. All three are optional, so a request that carries only the Workspace ID is complete.

The response is an object with four top-level fields:

| Field | Type |
|---|---|
| `data` | array of WorkspaceMember objects |
| `first_id` | string or null |
| `has_more` | boolean |
| `last_id` | string or null |

These fields divide into two groups. The members themselves are in `data`. The other three describe the page: `first_id` and `last_id` give the IDs at the two ends of `data`, and `has_more` reports whether further results exist in the requested direction. Both ID fields may be null, which code that parses the response has to allow for, whereas `has_more` is typed as a plain boolean.